**Standalone edits versus deploys inside a larger procedure**

How you arrived at the deploy steps for a Claude Enterprise MCP tunnel determines what comes after them. Someone who edited `values.yaml` or a file in `config/` and rolled it out as a task of its own finishes by testing the tunnel with a tool call. Someone who deployed because a different procedure's steps called for it is the exception to that final tool call test.